A developer running a code-review agent on her own cluster expected the worker to shut down cleanly whenever the scheduler stopped it. The agent's latest remembered notes keep disappearing on each scale-down.

`EnvironmentWorker`, the SDK worker for Claude Managed Agents self-hosted environments, installs no signal handlers. She has to turn SIGTERM and SIGINT into cancellation herself, so that changed memory store files get uploaded. In TypeScript that means aborting the `signal`, and in Go cancelling the context. In Python it means cancelling the task that runs `run()` or `handle_item()`:

```python
task = asyncio.create_task(EnvironmentWorker(client, workdir="/workspace").handle_item())
loop = asyncio.get_running_loop()
for signum in (signal.SIGINT, signal.SIGTERM):
    loop.add_signal_handler(signum, task.cancel)
with contextlib.suppress(asyncio.CancelledError):
    await task
```

The scheduler should send SIGTERM and give the worker 30 seconds or more before any hard kill.